The poll subscription lease is how a server SDK tracks poll subscribers under SEP-3415 (MCP Events Extension, non-normative SDK guidance, created 2026-10-05). The setup hook `on_subscribe` fires the first time a given lease key appears in a poll request. Each later poll for that key renews the lease. The teardown hook `on_unsubscribe` fires when the lease expires without renewal. The purpose is to keep upstream resources provisioned for poll from leaking.